**Q: I was browsing anthropics/claude-quickstarts and found an ISSUES.md under openshell-policy. Is it a bug tracker for Anthropic's own code?**

It is a list of problems in NVIDIA OpenShell. The file `managed-agents/self-hosted-sandboxes/openshell-policy/ISSUES.md` records what turned up while running the openshell-policy reference implementation against OpenShell, and it is addressed to OpenShell's maintainers so that they can confirm and fix each item. That reference proves each sandbox's network policy against a signed ceiling for Claude Managed Agents sessions.

Each entry says what was run, what happened, what was expected, and what the repository does about it in the meantime. Once an issue is fixed upstream, the workaround that the entry names can be dropped.